The `root-cause-capa` skill in Anthropic's Claude for Manufacturing plugin tells Claude to print every document it produces in the reply, in full. Saving a copy as well is fine, as Word or Excel and never `.txt`, but a file instead of the reply is not, because a document only on disk has been neither seen nor checked. A record handed to another skill is saved and summarised, never pasted as raw YAML. The name on an approval is asked for and never taken from the account.